**Q: When the safety monitoring flags something, who at Anthropic gets to look? Any employee?**

Only one group does: a small, specialized team of approved reviewers. Nobody else at Anthropic reviews what automated safety monitoring finds in your Claude Platform prompts and responses.

That team's access also depends on a workspace setting. The reviewers can access a workspace's data only while Anthropic Human Review, the name for this review process, is on for it.

Views leave a trail. Every time someone views your data, Access Transparency records an `anthropic_access` event, provided Access Transparency covers that access. It doesn't cover every piece of data in an organization.